An identity-line split in Claude Enterprise means running one organization per identity boundary, with each organization (a boundary around members, groups, settings, and data) configured on its own. A company chooses it when it operates distinct identity providers that cannot be joined into one shared sign-in, for example one unit on Okta and another on Microsoft Entra ID.